The DrugBank connector for Claude can write to a user's own DrugBank projects when the user asks it to, in addition to read-only querying. It creates and edits projects, which are pages of data blocks and note blocks. It also builds landscapes, either with `build_landscape` or with the landscape builder agent through `run_agent`. Administrators in the user's organization can limit which actions are allowed.